**New admin here. Do I need to tell anyone before I claim our domain in Claude Enterprise, or can I just do it?**

Tell them first. People at your company may already have personal Claude accounts registered with a work email. Claiming the domain can't be reversed, it starts their 30-day migration window as soon as you initiate it, and their personal accounts end up deactivated in every case. Your part as the Claude Enterprise admin is to forewarn those members before you initiate, so that nobody learns about the change only after their old account is gone. For example, an IT lead with about forty such members might send the notice two weeks before initiating the claim.